**A switch to Manual that repeats on every run**

In Claude Desktop on third-party (3P), a task can drop from Auto mode to **Manual** mode run after run instead of just once. This happens when each run uses a model without Auto mode support, and the earlier fallback did not overwrite the mode saved with the task. The behavior belongs to scheduled tasks, which retain their stored mode between runs.